**Getting a verdict and a rationale for each RAG answer**

To decide whether a RAG (Retrieval Augmented Generation) pipeline answered a question properly, a second Claude model can read the generated answer beside a reference answer and rule on it. Its reply carries written reasoning followed by `true` or `false`, in this shape:

```xml
<content>
<explanation>The Generated Answer is partially correct but misses a critical piece of information. ...</explanation>
<is_correct>false</is_correct>
</content>
```

This is the LLM-judged end-to-end evaluation from the Claude Cookbook's RAG guide of July 2, 2024. Claude 3.5 Sonnet did the judging in the recorded run, labelling the two texts Generated Answer and Correct Answer.